`effect_waterfall.png` opens the report under the Clinical Trial Forecast skill's `sim_finalize` prompt (anthropics/life-sciences). It runs from the reported phase 2 effect through one bar per adjustment the parameter sheet actually applies, in the model's order, to the median true phase 3 effect, and ends with the observed effect conditional on success. Claude may never split one parameter into several bars or add a bar for a mechanism priced inside another. The model's medians are used so the bars sum to the true-effect median, and the design's detectable difference and the 80%-joint-win threshold appear as horizontal reference lines.